The pdf-viewer plugin, a Claude marketplace entry for reading, annotating and interacting with PDF files, comes with nine tools according to its listing on claude.com. In the order shown there, they are `list_pdfs`, `display_pdf`, `interact`, `read_pdf_bytes`, `save_pdf`, `poll_pdf_commands`, `submit_page_data`, `submit_save_data` and `submit_viewer_state`. The listing names each of these tools without describing them individually.